# Resumable Messages: availability and the resumption signal

Resumable Messages is a beta capability of the Claude API in which a response can pause and a later request can continue the same turn. It is turned on under the beta header `resumption-2026-10-08`. Pausing is not tied to streaming: a streamed request and a non-streamed request can both come back paused.

## Models

Fourteen models work with the beta:

- Fable: `claude-fable-5-2`, `claude-fable-5-1`, `claude-fable-5`
- Mythos: `claude-mythos-5-2`, `claude-mythos-5-1`, `claude-mythos-5`
- Opus: `claude-opus-5-6`, `claude-opus-5-5`, `claude-opus-5`, `claude-opus-4-8`
- Sonnet: `claude-sonnet-5-6`, `claude-sonnet-5-5`, `claude-sonnet-5`
- Haiku: `claude-haiku-5-5`

## Platforms

The status is beta everywhere the feature is offered: the Claude API, Amazon Bedrock, Claude Platform on AWS, Microsoft Foundry, and Claude Models on Google Cloud in both the Anthropic managed and Google managed forms. Amazon Bedrock carries two restrictions. AWS GovCloud is excluded, and on Amazon Bedrock (bedrock-runtime) the feature is reachable through InvokeModel but not through Converse.

## How a response reports that it can continue

Once the feature is enabled, each response includes a `stop_details` object. Its `resumption` member has this shape when the turn can be resumed:

```json
{"type": "available", "token": "..."}
```

Two other types exist today. One is `unavailable`, and the other is `available_on_other_model`, which appears at a refusal. Anthropic can add more types, so the reliable test is whether `type` equals `available`. A client that instead tests for "anything except `unavailable`" would misread both `available_on_other_model` and any future type.